**So Claude Duet always asks my permission before it sends an email or buys something, correct?**

Not always. According to Anthropic, Claude Duet is built to check with you before it takes important actions, and sending an email and making a purchase are the two examples the company gives. Anthropic also states that the agent "won't always ask first." Its example of an exception is a task you have scheduled: when Claude Duet runs one, it may go ahead without checking with you. That case is offered as an example rather than as the only exception. The description comes from Anthropic's December 10, 2026 announcement that Claude Duet, its proactive agent for connected tools like email and calendar, was out of research preview.